**`managed-settings.json` locations for Claude Code**

`managed-settings.json` is the file that carries Claude Code's file-based managed settings, meaning organization policy stored on disk. It is supported on all platforms, and its path depends on the operating system:

```text
macOS:          /Library/Application Support/ClaudeCode/managed-settings.json
Linux and WSL:  /etc/claude-code/managed-settings.json
Windows:        C:\Program Files\ClaudeCode\managed-settings.json
```

WSL shares the Linux path. The Linux directory is named `claude-code`, while macOS and Windows use `ClaudeCode`.